**A conversation about why one delete call was not enough**

Two engineers at a Claude Enterprise organization were discussing a Python script that calls the Compliance API's Delete project endpoint on a project in the new projects experience.

**Ines:** The project has a lot of sessions. My call returned a 503 with no error code, so I assume nothing happened.

**Tomas:** Don't assume that. A 503 without an error code, or a 429, can arrive after some sessions have been deleted, and those stay deleted. A project with many sessions can take several calls to remove.

**Ines:** Then I loop until I see 200?

**Tomas:** Not blindly. Look at the `x-should-retry` header before the status. If it says `false`, you don't repeat the call, whatever the status is. Here is the order:

```python
def next_step(status, headers):
    """status is None after a timeout; header names are lowercase."""
    if status == 200:
        return "done"
    if headers.get("x-should-retry") == "false":
        return "stop"
    if status is None or 500 <= status <= 599:
        return "retry with backoff"
    if status == 429:
        return f"wait at least {headers.get('retry-after')} seconds, then retry"
    return "handle separately"  # for example 403 or 409
```

**Ines:** So a 429 carrying `x-should-retry: false` stops, even though 429 has its own branch.

**Tomas:** Yes, the first match wins. Without that header, a timeout or any 5xx gets repeated with backoff. A 429 means waiting no less than the seconds given in `retry-after`, and if 429 comes back again, you back off.

**Ines:** My 503 had no such header.

**Tomas:** Then back off and send it again.